A QA tester named Kwame has been handed a command-line (CLI) assistant and told that it can now pull documents into conversations with Claude. He needs a quick way to confirm that it works from end to end.

The feature under test is Model Context Protocol (MCP) resource access, in which the application's MCP client fetches data exposed by an MCP server and includes it in the prompt. Kwame can test it through the CLI application by typing something like "What's in the @report.pdf document?" and checking four behaviors. The system should:

- show the available resources in an autocomplete list,
- allow him to select a resource,
- fetch the resource content automatically,
- include that content in the prompt to Claude.

If all four happen, Claude receives the document content directly and needs no tool call to access it.